Claude Sonnet 5.5 is the previous Sonnet, still served on the Claude API. It succeeded Claude Sonnet 5 at the same $2 input / $10 output per million tokens (MTok), the one pricing difference being cache reads at $0.10 per MTok. It uses Claude Sonnet 5's tokenizer and has a 1M context window with 128K max output. Adaptive thinking is on by default, and effort defaults to `high`, with the effort levels recalibrated.